An IT administrator at a large materials company is closing old help desk tickets. One researcher asked why the desktop science app still worked on his company account in late December, when a friend with a personal Pro subscription had already been cut off.

The answer lies in the company's Enterprise plan. For Enterprise organizations, access to the Claude Science desktop app ended on January 8, 2027. That was later than December 16, 2026, the date for Pro, Max, Ultra and Team plans, so the friend's access ended first.

Both dates have passed and the standalone app has closed. The administrator can reply that Claude Science is now in Claude, and that saved work won't be deleted but must be added at claude.ai/move-claude-science, since it won't move automatically.